Couples join a wedding-planning company's Slack as guests, and the planners want every reply in those conversations to come from a person. Their current habit is to remind colleagues by hand. Claude Tag has a setting for this, the guest policy, which decides what Claude does while a Slack guest is present. With the type `restrict`, Claude doesn't answer while a guest is in the channel.

The Claude Tag API (beta, Claude Enterprise organizations only) sets it for a whole workspace in Python:

```python
client = anthropic.Anthropic()

workspace = client.beta.organization.claude_tag.slack_workspaces.update(
    "slws_011CZkZnWa7xPc3uJfZe5LgT",
    settings={"guest_policy": {"type": "restrict"}},
)

print(workspace.settings.guest_policy)
```

Timing matters. Changing a workspace's guest policy can end Claude's running sessions in the channels that inherit it, and changing a single channel's policy can end the sessions running there.